Skills do not replace Model Context Protocol (MCP), according to Anthropic, because the two solve different problems. MCP provides Claude with connectivity to external tools and data, while skills provide procedural knowledge for how to use that connectivity effectively. Answering the question "Do skills replace MCP?" in its December 19, 2025 article "Extending Claude's capabilities with skills and MCP servers," Anthropic says no and adds: "Most powerful workflows use both."